The verb in a request can mislead about which permission a session resource call needs on Claude Models on Google Cloud (Anthropic managed). Adding a resource with `POST /v1/sessions/{session_id}/resources` is not covered by `sessions.create`, which applies to `POST /v1/sessions` alone. Removing one with `DELETE /v1/sessions/{session_id}/resources/{resource_id}` is not covered by `sessions.delete`, which applies to `DELETE /v1/sessions/{session_id}` alone. Both calls, along with changing a resource through `POST /v1/sessions/{session_id}/resources/{resource_id}`, require the Google Cloud IAM permission `sessions.update`.